On Monday morning, a mobile developer named Tomoko sees Claude Code ask her to approve an environment variable she has never heard of. She declines, and Claude Code exits.

Her company signs developers in through the Claude apps gateway, and an administrator has added this to the `env` block of a policy with Claude Code settings:

```yaml
CLAUDE_CODE_GATEWAY_HINT_HEADERS: "1"
```

Adding that variable is a preparation step for `require_loaded_settings`, the gateway setting that rejects most programs other than Claude Code. Developers running a Claude Code version before v2.1.340 see a prompt to approve the variable, and declining makes Claude Code exit.

Tomoko can approve the prompt rather than decline it, and she should update to Claude Code v2.1.340 or later. For administrators, the recommended order is to have developers update to v2.1.340 first and add the variable afterward.